In most regulated workflows, letting an error slip through is far more serious than raising a false alarm, according to Anthropic's forward deployed engineering team, which typically sets scoring weights by the cost of each error. The scoring derives from the acceptance criteria that approvers will judge the agent on. Matchable answers get checked in code, while judgment calls get a model score under a rubric written by subject matter experts, who also look over a sample. The team's playbook calls these two mechanisms graders.